The Claude marketplace listing for Gmail, a connector that links a user's Gmail to Claude, names three situations it is meant for. The first is finding a message that the user remembers sending. The second is catching up on email chains that the user missed. The third is preparing for meetings. The listing calls the connector "Perfect for" these three uses, and that description is the listing's own claim.